**Commercial or consumer: checking whether the DPA guidance applies**

Someone on Claude Free or Claude Pro is using a consumer product, and Anthropic addresses those products in guidance of their own. A customer of Claude for Work or the Claude API is using a commercial product, and for that group Anthropic explains that an addendum is automatically part of its Commercial Terms of Service and is accepted along with them. That addendum is the Data Processing Addendum (DPA). If Claude is accessed via a third-party platform or service provider, the third-party platform's terms of service govern that use.